`partial_json` is the field that carries tool arguments while a Claude Messages API response streams. It belongs to the `input_json_delta` delta, which updates the `input` field of a `tool_use` content block:

```json
{"type": "input_json_delta", "partial_json": "{\"location\": \"San Fra"}
```

The value is a partial JSON string, a format that supports maximum granularity. The example stops in the middle of a city name and has no closing brace. The final `tool_use.input`, by contrast, is always an object.